**Permissions behind `inferenceBedrockSsoRoleName`**

`inferenceBedrockSsoRoleName`, a key of Claude Desktop on 3P (third-party inference), points to an IAM Identity Center permission set, and what that permission set needs depends on the service. For Bedrock it needs one entry:

```
bedrock:InvokeModel*
```

For Claude Platform on AWS it needs three:

```
aws-external-anthropic:CreateInference
sts:GetWebIdentityToken
sts:TagGetWebIdentityToken
```

The administrator grants these in the permission set and enters that set's name as the key's value.